**Giving Claude the job ID for async work**

To cancel job 12 through a tool that takes a job ID, Claude first has to learn that ID. With multiple jobs in progress, it also has to work out which one a piece of output came from. For async tools in the Claude API (on a supporting model), restating the ID in every late result, meaning output delivered afterward, can help with the second need. The first need is met by the `content` of the running result, which names the job and says that it's still in progress:

```json
{
  "type": "tool_result",
  "tool_use_id": "toolu_01",
  "content": "Started job 12. The tests are still running.",
  "status": "running"
}
```